**What the Flexport plugin does**

The Flexport plugin, according to its listing in the Claude marketplace, helps users with five kinds of work. They can search logistics reference data, track and browse shipments, review quote requests and pricing, request rates, and create freight bookings. The listing says that Flexport helps users do these things "through Anthropic."